**What wording gets Claude to draw a graph of my syllabus?**

*I want something visual that shows where my course order can bend. Is there a phrase that reliably points Claude that way?*

Ask "which topics depend on which." That phrasing gets Claude to answer with a graph because it is a question about structure: how the pieces of the course relate to one another. A graph suits that question, since it shows where the flexibility in a sequence lies. Attach the syllabus, which can be as simple as topics with week numbers, and put the phrase in your request, for example by asking Claude to map out which topics actually depend on which and where the sequence is locked.